A hotel group's reservation tools went dark for one region. The team was moving its Claude Enterprise MCP tunnel to a new certificate authority (CA), and an Owner tidied away the old entry while a second cluster still served the old certificate.

Revocation takes effect at once: any install still using a revoked CA fails requests immediately, and keeps failing until an Owner adds that CA again or the team replaces it on that install.

Revoking therefore comes late in a replacement. First, every install must serve the new certificate. Next, a test with a tool call must pass. Only then does an Owner open the tunnel's page from **Organization settings > Tunnels** in claude.ai and revoke the old CA under **Certificates**, picking it out by the old fingerprint that was recorded at the start.